`https://api.anthropic.com/v1/messages/count_tokens` is the Claude API URL for counting the tokens in a Message without creating it. A curl call sends a JSON body with `messages` and `model`, plus three headers: the content type, `anthropic-version: 2026-10-21`, and a bearer `Authorization` header holding the API key. This request counts tokens for `claude-opus-5-5`:

```bash
curl https://api.anthropic.com/v1/messages/count_tokens \
    -H 'Content-Type: application/json' \
    -H 'anthropic-version: 2026-10-21' \
    -H "Authorization: Bearer $ANTHROPIC_API_KEY" \
    -d '{"messages": [{"content": "Hello, world", "role": "user"}], "model": "claude-opus-5-5"}'
```